Hana sized her Postgres connections for the four copies of the Claude apps gateway that normally serve her company's Claude Code users on Amazon ECS. The numbers fit on quiet days, yet the database runs short whenever she deploys a new version.

Her count missed the overlap. Sizing the gateway's connection pool means counting the most replicas that run at once. Start from the autoscaling maximum, or the replica count if there is no autoscaling, and add the extra replicas a rolling update starts before it stops old ones. On Amazon ECS with default settings, and on Cloud Run, the extras can be as many again.

Hana doesn't autoscale, so four replicas can become eight during a deployment. Each opens up to `store.max_connections` connections, five by default, so she plans for 40 connections and not 20.